**Is paying for the most capable Claude model ever justified, or should I always end up on a cheaper one?**

It can be the right choice. Your accuracy floor, the share of test cases a model must get right before you'd ship it, settles which models are candidates, and cost only decides among those. On a harder task, the most capable model might be the only one that clears the floor, and then you should choose it even though it costs more.

The opposite happened in Claude Academy's August 2026 demo, where Claude Sonnet 5 and Claude Opus 5 both got all 50 cases right, so the cheaper Sonnet 5 was picked. Run every model on your own cases with the same prompt to find out which situation you're in.